`inMeetingServiceListener()` is the way events are handled in Client View, the full-page option of the Zoom Meeting SDK for Web, according to the zoom-meeting-sdk-web skill in the partner-built Zoom plugin for Claude. Component View, the embeddable option, has a different mechanism for the same job: the pair `on()` and `off()`.

```text
Client View events:    inMeetingServiceListener()
Component View events: on() / off()
```

The skill lists this next to the other differences between the views, which cover the entry object, the API style and the password parameter.